Running a twelve-week language course, a tutor wants her students to join lessons from a mobile app in which she leads the room and manages who is in it. She is unsure whether she must also commit to written transcripts and saved recordings from the first release. The Zoom plugin for Claude, in Anthropic's knowledge-work-plugins repository under `partner-built/zoom-plugin`, addresses this in its Video SDK Flutter guide with the "live class / cohort experience" scenario. The core of that scenario is an instructor-hosted session with participant management, which matches her role as the person leading the lesson. Transcription and cloud recording control are listed as optional. Her developer can build the hosted session and participant management in Flutter first, and include or leave out transcription and cloud recording control depending on what the course needs.